**Q: I'm new to Claude's Linked billing. How does a request get charged to one particular customer?**

There are two routes, and both go through your OAuth app's operator service account, the non-human account chosen to bill linked customers. On the first route, the operator uses its own credential and names the customer's user profile. On the second, the request uses the customer's own OAuth access token. That token counts as the operator account, but it's limited to billing the one customer it belongs to. Which route you pick also decides whether you need refresh tokens through the **Offline access** setting. Linked billing, where customers pay for usage through their own Claude organization, is in beta on the Claude API.